*Worried I'm missing features: if I depend on the two smaller Anthropic Java SDK artifacts directly, do I lose whatever extra code sits in `anthropic-java`?*

There is no extra code to lose. `anthropic-java` contains no logic of its own. Its job is to depend on two other artifacts and expose their APIs.

The first, `anthropic-java-core`, holds the core SDK logic and has no dependency on OkHttp, the HTTP library. The second, `anthropic-java-client-okhttp`, does depend on OkHttp and exposes the client classes `AnthropicOkHttpClient` and `AnthropicOkHttpClientAsync`. A standard install gets both through one line:

```kotlin
implementation("com.anthropic:anthropic-java:3.27.0")
```